`form_fields` is the list in `fields.json` that describes individual fields on a non-fillable PDF form, as defined by FORMS.md in the PDF skill of the research-agent demo (anthropics/claude-agent-sdk-demos). Every entry contains six keys: `page_number`, `description`, `field_label`, `label_bounding_box`, `entry_bounding_box` and `entry_text`. The text-field example in FORMS.md uses these values:

```
{
  "page_number": 1,
  "description": "The user's last name should be entered here",
  "field_label": "Last name",
  "label_bounding_box": [30, 125, 95, 142],
  "entry_bounding_box": [100, 125, 280, 142],
  "entry_text": {
    "text": "Johnson"
  }
}
```